In a chess-coaching app built on Claude Opus 4.8, a regular expression scans the model's reasoning for candidate moves and feeds them to the board logic. The same reasoning appears in a "coach's notes" box. The developer is now moving to Claude Fable 5.2.

The regular expression has to go. When migrating from Claude Opus 4.8 to `claude-fable-5-2`, any code that parses the `thinking` field should treat it as display text only, something to show a reader and nothing the program depends on. The app should ask for candidate moves in the reply itself and read them from the `text` blocks.

The notes box can stay. To receive readable summaries of the reasoning from Claude Fable 5.2, the Messages API request sets `thinking.display` to `"summarized"`. The app then finds the blocks whose `type` is `thinking` and renders the non-empty ones.